**Why does `ant beta:worker` miss my self-hosted Claude Managed Agents server even with `--profile cma-server`?**

The `ant beta:worker` commands ignore `--profile`. They reach a self-hosted server once `ANTHROPIC_BASE_URL` is set to the URL that you gave `cma-server-admin login`:

```bash
export ANTHROPIC_BASE_URL=https://cma.example.com
```

Other `ant` CLI commands treat the flag differently. Passing `--profile cma-server` makes them use the profile that the login command wrote. They have a catch of their own: after `ant auth logout`, they stop using the active profile. Keep the variable set for those commands as well, because without it a request can go to `api.anthropic.com`.